**Q: Which plan gets the merged chat and Cowork experience in Claude, and what is the setting called?**

The new unified Claude experience is available on Enterprise plans. In admin settings it appears under the name **Chat and Cowork unified**. It is off by default in existing organizations and turns on by default on November 16, 2026.

Three configurations can't use it yet: organizations with zero data retention (ZDR), organizations on the HIPAA-ready configuration, and organizations with customer-managed encryption keys (CMEK). An Enterprise organization with any one of those doesn't have access to Chat and Cowork unified for now.